A developer finishing a bookmarking service's connector has a redirect helper that answers with status 307, and plans to use it after the user clicks allow.

In signing in with Claude (beta), any redirect after the permission screen's form must use status 302 or 303. A 307 sends the form's contents to the client. The permission screen is the page where the person allows an OAuth client, such as Claude, to access their account.

To complete Claude's authorization request, the connector's authorization server checks that it saved the request less than 30 minutes ago. If so, it redirects to that request's `redirect_uri` with the server's own authorization code and Claude's `state`. The bookmarking developer switches the helper to 302 or 303 and adds the time check.